"Blocked sensitivity labels" is the Claude settings page for sensitivity label blocking, in beta for Enterprise plans. Clicking "Add labels" there lets an Owner or Primary Owner search for, select, and add Microsoft Purview labels, and labels are removed on the same page. Up to 48 labels can be blocked in each Microsoft Entra tenant, counted across every Claude organization connected to it. A new label can take time to appear; signing in to Microsoft again refreshes the list.